**Q: I set `endUserAttribution` to `false`, so our Claude Desktop telemetry has no user identity now, right?**

Not entirely. In Claude Desktop on third-party (3P), setting `endUserAttribution` to `false` removes the `enduser.id` identity, the signed-in user's identity, from the app and from the OpenTelemetry export sent to your collector.

The export has a second identity attribute, `process.owner`, which holds the operating-system login name. `endUserAttribution` doesn't control it, and `process.owner` is always present, so your records still carry that attribute. One more exception applies: a static `enduser.id` set in `otlpResourceAttributes` is still sent even with `endUserAttribution` set to `false`.